A developer of a research assistant might assume that users who logged in with their Claude accounts can now be charged for the Claude calls the product makes. They can't. Approving a request in signing in with Claude (beta) neither permits billing the user nor lets the app use Claude for them. Having customers pay for the Claude usage inside a product requires a different feature, and that feature is Linked billing.